**Turbooffice for Claude: An Overview**

Turbooffice is a plugin in the Claude marketplace for real estate work. It lets a user handle their deals in TurboOffice from inside Claude, and its scope covers offers, contracts, documents, tasks and what each deal still needs. The plugin includes a connector, also named Turbooffice, that connects to turbooffice.ai.

The plugin's tools do more than look up information. They read the user's deals, they change them, and they can send email to the user's clients and teammates. Four actions are held back until the user approves them:

1. Sending paper for signatures.
2. Voiding paper that is out for signatures.
3. Ending an offer.
4. Recording a contract.

Two of the four concern the signature process, at its start and at its cancellation. The other two concern the end of an offer and the recording of a contract.

Alongside the connector, the plugin's marketplace listing names a set of skills, each covering one area of work in TurboOffice. They include account, agreement-terms, cma, contract, deal and forms. The account skill stands apart because it concerns the user's own TurboOffice account and not a deal. The others cover a deal's pricing and agreement period (agreement-terms), the pricing of a home (cma), offers that already exist (contract), the deal with its clients and photos (deal), and library forms that no other skill composes (forms).